TeamCity CLI, a plugin in the Claude plugin marketplace on claude.com, gives Claude a set of abilities within TeamCity CI/CD. Its listing says that the plugin enables Claude to explore builds, view logs and start jobs, and also to manage queues and agents. The listing ends the enumeration with "and more," so these named tasks are not presented as a complete set. The plugin is an agent skill that uses the `teamcity` command-line tool.